**Q: A colleague told me that if I never touch the effort setting on Opus 4.8, it runs at high, and that this holds both in Claude Code and over the API. Is that correct?**

Yes, your colleague has it right. The effort parameter is the setting for how much effort Claude puts into a response, and for Claude Opus 4.8 it defaults to `high` on every surface. Anthropic's changelog names Claude Code and the Messages API specifically as included.

In practice, a Messages API request to `claude-opus-4-8` that leaves effort unset starts from the same default level, `high`, as a Claude Code session on Opus 4.8 in which nobody has changed it. The default for Opus 4.8 does not vary by surface.